**Claude found something from my chat last week, so can it also pull up what I did in yesterday's Code session?**

No. In a Chat conversation in Claude Desktop on third-party (3P), Code sessions are off limits: Claude can't read them. What it can search and read are your earlier chats and tasks on the device, which explains how it found last week's chat.

That access depends on the version. It exists in Claude Desktop 19.56994.0 or later, where Claude searches and reads other chats and tasks without asking first, and it can be turned off. Before 19.56994.0, Claude in Chat can't read other chats and tasks either.